Which URL receives refresh requests for an OAuth-protected MCP server in Claude Managed Agents (beta)? Always the one given at credential creation, and it cannot be edited afterward. The right choice is therefore the token endpoint belonging to the OAuth flow from which the refresh token came. On an `mcp_oauth` vault credential this URL lives in `refresh.token_endpoint` (`refresh.tokenEndpoint` in Java and PHP, `Refresh.TokenEndpoint` in C# and Go).